**Group DMs in Claude Tag**

Claude Tag can work in a Slack group DM, which suits shared work among a few people without creating a channel. In a group DM, Claude uses the access that an admin set for the workspace and the organization. The work bills to the organization. A typical request looks like this:

```text
@Claude draft a rollout checklist for the pricing page change.
```